**What credential does my worker present to Managed Agents, and who looks after it?**

It presents an environment key, and you look after it. In a Claude Managed Agents (beta) self-hosted sandbox, the worker is the program you run to carry out the agent's bash and file tool calls, and the environment key is what it authenticates with. Storing and rotating that key is your work, as are operating the worker hosts and hardening them. A cloud environment, where Anthropic runs the sandbox, leaves you nothing to operate.

One platform exception applies. On Claude Platform on AWS and on Claude Models on Google Cloud (Anthropic managed), the worker uses the platform's credentials instead of an environment key.